To inspect one turbine vendor's login, a wind-farm maintenance tool downloads the list of every saved secret and loops until the ID matches. The same tool has empty stubs for editing that login and for removing it.

The Claude Managed Agents API (beta) addresses a single secret directly. The secret is a credential inside a vault, and its path combines both IDs: `/v1/vaults/{vault_id}/credentials/{credential_id}`. Three methods work on it:

- `GET` runs GetCredential and returns the credential's metadata.
- `POST` runs UpdateCredential and updates it.
- `DELETE` runs DeleteCredential and deletes it.

The loop becomes one `GET`, which the tool should treat as a metadata read. The edit stub becomes a `POST` and the remove stub a `DELETE`, all on the same URL and all sent with `anthropic-beta: managed-agents-2026-04-01`.